Hana is watching a recorded lesson in which the instructor starts a Python MCP server from a browser page, and a row of tabs appears. She pauses the video to note how to tell the server is live and which areas can be explored.

The video shows version 1 of the MCP Inspector, the testing tool built into the Python MCP SDK. After the instructor clicks "Connect", the status reads Connected and a navigation bar offers six tabs: Resources, Prompts, Tools, Ping, Sampling and Roots. Tools is where a server's tools are tested.

When Hana tries it herself with `mcp dev mcp_server.py`, she gets version 2 rather than version 1. It requires Node.js 22.19 or later, and she connects by turning on the switch on the server's card.